The Allium connector, which lets users query and analyze blockchain data in Claude, comes with real-time APIs. According to its Claude marketplace listing, those APIs cover four things: token prices, wallet balances, holdings P&L (profit and loss), and Hyperliquid markets. The listing names them in addition to SQL queries across chains and ready-made metrics.